**Starting from the credential you already hold**

If what you hold is an AWS credential, a self-hosted Claude Managed Agents server can use it to call Amazon Bedrock, with `inference.provider` set to `bedrock`. Google Application Default Credentials lead to Claude Models on Google Cloud (Google managed) and the value `vertex`. Microsoft Foundry accepts two kinds, a Foundry API key or Microsoft Entra ID, and both go with `foundry`. A key or token that your own model gateway accepts goes with `gateway`.